**A new gateway tool can run unapproved**

Imagine that an AgentCore Gateway, the MCP server for an agent in the Claude Managed Agents beta on Amazon Bedrock, gains a tool after the agent was created. The agent's call to that tool might execute with no approval from you. This happens because later additions fall under the permission policy of the MCP toolset tied to that gateway. The policy in this scenario is `auto`, which allows a call to run unapproved, wait, or be denied.